**Forgot to log hours all day. Can Claude rebuild my timesheet in Referent?**

Yes, through the time-entry skill in the Referent plugin, which connects Claude to a law firm's Referent workspace over MCP. Reconstructing a timesheet from the day's work is one of the uses its listing names, along with logging time, billing hours, and recording what you worked on. The skill does two things: it captures billable time into Referent, and it writes client-ready narratives for that time. When the time later needs to go on a bill, the plugin's separate billing-prep skill collects unbilled time into a pre-bill for review.